Imagine two people who each create a session on a self-hosted Claude Managed Agents server, and a model gateway that has to tell them apart. A Microsoft Entra ID token issued to the server's Azure identity can't do that, because it identifies the server and neither person. That is the kind of token `supplier: azure` obtains, using an identity configured as for Entra ID under Microsoft Foundry. This gateway needs the `oauth_exchange` supplier.